**Two `design_project_statement_accepted` events have different `statement_id` values. Does that field identify the member's click, or what?**

It identifies the statement, not the click. In the Compliance API activity feed (`GET /v1/compliance/activities`), `design_project_statement_accepted` records a member at a HIPAA organization choosing to move Claude Design projects to claude.ai artifacts after being shown a statement about the move. The `statement_id` string, for example "one-2026-11", tells you which statement that member saw. Whenever a statement receives new wording, it receives a new value, so the field lets you tell which version of the text was on screen for each member.